**Q: Who is behind Kepler, the startup Anthropic wrote about for verifiable AI in finance?**

Kepler was founded in 2025 by Vinoo Ganesh, its CEO, and John McRaven, its CTO. The company built deterministic infrastructure that acts as a trust and verification layer for AI in financial services. Its stack is AWS, Rust, Python and containers for orchestration. Anthropic profiled the company on April 30, 2026, in an article titled "How Kepler built verifiable AI for financial services with Claude." The piece belongs to the series "How startups build with Claude," which highlights how startups are transforming their industries with AI.